Section 8.1 (Efficacy Assessments) of the clinical-trial-protocol skill's FDA clinical protocol template, in anthropics/healthcare, covers screening as well as efficacy procedures. It asks for the sequence of events during screening, any decision points on participant eligibility, and the time frame before enrollment within which screening procedures must be performed, giving "within 28 days prior to enrollment" as an example. If a separate screening protocol is developed, the protocol describes how it will be used to identify participants. Any special conditions that must be achieved during enrollment and/or initial administration of the study intervention are discussed too.